**Q: It's AWS, so the model name needs `anthropic.` in front, right? I'm calling Claude Opus through `AnthropicAWS` in Python.**

Leave the prefix off. `anthropic.`-prefixed model IDs are an Amazon Bedrock convention. `AnthropicAWS` is the client for Claude Platform on AWS, which Anthropic operates, and it takes the bare first-party strings such as `claude-opus-5-6` and `claude-sonnet-5-6`.

```python
from anthropic import AnthropicAWS

client = AnthropicAWS()  # reads AWS_REGION and ANTHROPIC_AWS_WORKSPACE_ID
client.messages.create(
    model="claude-opus-5-6",
    max_tokens=1024,
    messages=[{"role": "user", "content": "Hello"}],
)
```

Once constructed, the client is used exactly like `Anthropic()`, so model IDs from first-party code carry over unchanged. IDs copied from a Bedrock integration need to be replaced with the bare form.